The Trello connector on Claude can be used to clean up and triage to-dos automatically. The example prompt that its Claude marketplace listing gives for this use is "Move everything in my Trello Inbox onto boards." With that one natural-language request, the user asks Claude to take all the items in the Trello Inbox and place them on Trello boards.